The Mobile app restriction setting in Claude follows a most-restrictive rule when the organization's option and a user's custom roles differ (restricting by role is Enterprise only). A role can add to the organization's restriction but can't loosen it, and one restricting role is enough to block someone. To block everyone except a few people, leave the organization at No restriction, assign a custom role with a restriction to a group that contains everyone else, and change each of those people's role to Custom on the Members page.